**Chaining `ant` commands on a returned ID**

A later command often needs a value that an earlier Claude API call returned, in bare form. With the `ant` CLI this takes two steps on one command line: narrow the response to the field, then print the string with no quotes around it. The beta agent commands show the pattern:

```sh
AGENT_ID=$(ant beta:agents create --name "My Agent" --model '{id: claude-sonnet-5-6}' --transform id -r)
ant beta:agents retrieve --agent-id "$AGENT_ID"
```

Narrowing is done by `--transform` with a GJSON path. The jq-style unquoting comes from `-r`, whose long name is `--raw-output`.